`anthropic[bedrock]` and `anthropic[aws]` look interchangeable but install support for different services in the Anthropic Python SDK. Each bracketed word is a pip extra, an optional add-on to the base `anthropic` package. The `bedrock` extra is for Amazon Bedrock. The `aws` extra is for Claude Platform on AWS.

```bash
# Amazon Bedrock
pip install "anthropic[bedrock]"

# Claude Platform on AWS
pip install "anthropic[aws]"
```